Priya builds internal software for a logistics company and has two requests on her desk. One is a nightly job whose steps never change. The other is an assistant for dispatchers, who ask for something different every hour. She plans to build both with the Claude API and wonders whether one design can serve both.

The deciding question is whether she knows the steps in advance. For the nightly job she does, so a structured workflow fits: a fixed sequence of steps that she defines herself. For the dispatcher assistant she is not sure what the steps should be, so an agent fits better. With an agent, Priya gives Claude a goal and a set of tools and lets Claude work out how to combine them. She should expect trade-offs in reliability and cost for that flexibility.